The release note is due, and the release agent has just started deploying `main` to staging. The user would like the draft right away and has no wish to sit through the deploy first. Claude Managed Agents (beta, header `managed-agents-2026-04-01`) covers this situation with async tools: the client runs the slow custom tool in the background, asks for the note in the same session, and the agent can write it while the deploy is still going.